`networkPolicy.egress.mcpServers` lists your MCP servers when a Claude Enterprise MCP tunnel uses the Helm chart's egress policy. An entry gives labels, a namespace and a port, or a CIDR and a port. A default rule allows pods in the release's namespace, but the first entry ends that rule, so servers in that namespace must be listed too.

```yaml
networkPolicy:
  egress:
    enabled: true
    mcpServers:
      - {labels: {app: docs-mcp}, namespace: docs, port: 8080}
      - {cidr: 10.0.12.7/32, port: 9000}
```